The Remesh connector for Claude provides tools for retrieving conversation content and data from a workspace on the Remesh research platform. They include `get_conversation`, `get_conversation_messages`, `get_message` and `get_conversation_meta_stats`, along with `get_basic_question_info` and `get_basic_segment_info`. One more tool in this group, `export_conversation_data`, begins with export where the others begin with get.